A customer who wants to complete a task needs to know what to have ready, which actions to take in order, how to confirm success, and what to do if something goes wrong. A knowledge base article built for that need uses this heading outline, with an overview placed under the title:

```
# How to [accomplish task]
## Prerequisites
## Steps
### 1. [Action]
### 2. [Action]
## Verify It Worked
## Common Issues
## Related Articles
```

This is the how-to article type, one of the templates Claude follows in `/kb-article`, a skill in the customer-support plugin of Anthropic's knowledge-work-plugins repository.